To prepare a zoning-history report, a real-estate analytics agent reads council minutes, planning filings and local news archives, one after another. The raw text piles up in its context long before it starts writing.

A multiagent session in Claude Managed Agents (beta) suits both halves of this problem: researching several sources in parallel, and reading a lot of material without filling the lead's context. The lead becomes a coordinator. Each source goes to a subagent in its own thread with a fresh context window, the threads run in parallel in one container, and only each report comes back.

The simplest start is a roster containing `{"type": "self"}`, which lets the coordinator spawn copies of itself, set under `multiagent` with type `multiagent_20261001`. Delegation tools are provided automatically. This pattern is not meant for agents that answer one question at a time, and small single-step tasks are a poor fit.